`message-threads-2026-08-12` is the beta header for message threads, the Claude Messages API feature that stores a conversation on the server for a short time. Pair the header with the `thread` parameter on a Messages request. The beta is offered on four platforms: the Claude API, Claude Platform on AWS, Claude Models on Google Cloud (Anthropic managed) and Microsoft Foundry. An ordinary Python SDK request passes the header through `betas`:

```python
import anthropic

client = anthropic.Anthropic()

first = client.beta.messages.create(
    model="claude-opus-5-6",
    max_tokens=1024,
    messages=[{"role": "user", "content": "Hi! I have a question about an order."}],
    thread={"type": "create"},
    betas=["message-threads-2026-08-12"],
)
```